A freight-logistics company already runs its systems on AWS under an existing spending commitment, and its platform engineer is adding Claude to summarize shipment delays. She wonders whether she must go to Anthropic directly, and which credentials her service would use otherwise.

Claude can be reached in two ways: through the first-party Claude API at `https://api.anthropic.com`, or through cloud platforms on AWS, Google Cloud or Microsoft Azure. The choice rests on infrastructure, feature availability, compliance requirements and pricing preferences. Her infrastructure and cloud commitment point toward an AWS option, either Amazon Bedrock or Claude Platform on AWS. Because feature availability varies by platform, she should confirm that the features she needs are offered there.

On a cloud platform, her service authenticates with that platform's own credentials.